A market analyst supporting a sales team studies whole sectors and wants to know whether a plugin has tools for that, or only for single companies. Draup for Sales, Draup's plugin in the Claude marketplace, lists industry-level tools under the prefix `ecosystem_`. Among those named in the listing are:

```
ecosystem_get_vertical_it_spend
ecosystem_get_vertical_key_priorities
ecosystem_get_vertical_outsourcing_vendors
ecosystem_get_vertical_outsourcing_customers
ecosystem_get_vertical_organization_top_employers
ecosystem_get_vertical_organization_top_startups
ecosystem_get_organization_increasing_workforce
ecosystem_get_organization_decreasing_workforce
```

A vertical is an industry sector, and the word appears in six of these eight names. The listing separately describes the plugin's industry views as covering top priorities, IT spend, outsourcing vendors, top employers, and fast-growing or shrinking companies in a vertical. The analyst can ask about an industry and get answers grounded in Draup's proprietary data.